The Messages API is the only Claude Platform interface where a developer can set an extended thinking budget, the `budget_tokens` value that tells Claude how many tokens to aim to think with. Managed Agents does not offer that control. For an agent, set effort on the agent's model. On Claude 4.5 models, Managed Agents switches on manual thinking by itself with a fixed budget that cannot be changed, and on newer models it uses adaptive thinking. Extended thinking is deprecated.